With CMEK (customer-managed encryption keys) set up on Claude Platform, the customer's own key encrypts message content, MCP and tool configuration, and files and attachments. The route a file takes makes no difference: it's covered whether it was sent inline with a request or uploaded with the Files API. These rules describe Claude Platform only. Anthropic documents what CMEK covers on Claude Enterprise separately.